`phone_call_log:read:admin` is the Zoom classic OAuth scope for viewing all users' call history information. Seven APIs are associated with it in the classic OAuth scopes reference of the Zoom plugin (`partner-built/zoom-plugin` in anthropics/knowledge-work-plugins): Get account's call history, Get account's call logs, Get call history, Get call history detail, Get call log details, Get call element and Get user's call logs.